**TypeScript on AWS: force signing, and find the Bedrock key**

*Two quick ones for v1. How do I make the Claude client sign with AWS credentials instead of using a key? And where did the key on `AnthropicBedrock` go? I read it from `client.authToken`.*

For signing, pass `apiKey: null`. On the AWS and Bedrock clients in the TypeScript v1 packages (`@anthropic-ai/aws-sdk` and `@anthropic-ai/bedrock-sdk`, paired with `@anthropic-ai/sdk` v1), that value now clears the key, and the client signs its requests with AWS credentials.

As for the property, `AnthropicBedrock` stored its key in `client.authToken` in v0 and stores it in `client.apiKey` in v1:

```typescript
// v0
client.authToken
// v1
client.apiKey
```

Update any code that reads the old property.